The Clarify plugin for Claude, listed in the Claude marketplace, includes a group of tools for records and data in the Clarify CRM (customer relationship management) system. They are named `get-records`, `create-records`, `update-records`, `merge-records`, `query-data` and `add-comment`. The plugin's tool list also contains `get-current-user` and `get-schema`.